Top-level usage of 23,000 input and 1,000 output tokens can hide a much larger step in a Claude Messages API response. In one example with threshold compaction (beta) active, a summarization pass came first, and those top-level figures simply repeat the single non-compaction iteration that followed. That final iteration also shows how big the effective context is once compacted. Both steps are listed in `usage.iterations`:

```json
"iterations": [
  { "type": "compaction", "input_tokens": 180000, "output_tokens": 3500 },
  { "type": "message", "input_tokens": 23000, "output_tokens": 1000 }
]
```